To see how recent span deliveries to a Claude API telemetry destination (an OTLP/HTTP endpoint) turned out, call `GET /v1/organizations/telemetry_destinations/{destination_id}` and read `last_success_at`, `last_error_at`, and `last_error`. These three fields are nested two levels deep in the response. They sit in a `traces` object inside `delivery_health`, so the full location is `delivery_health.traces`, which is separate from the top-level `traces` object.